**Q: We deleted a big module Claude Code wrote last week, yet "Lines of code accepted" in the Console didn't drop. Bug?**

That's expected behavior. In the Claude Console's Claude Code dashboard for API customers, **Lines of code accepted** is not a count of code surviving in your repository. It totals the lines that Claude Code's Edit and Write tools added or removed in edits that were accepted, and deleting those lines afterward doesn't lower the figure.

Two other details shape the number. Removals count as well as additions, so an accepted edit that takes out lines still contributes. Rejected suggestions are left out entirely.